Subtitle translators at a small agency have worked with a Claude Managed Agents assistant for a season, yet it never kept notes between jobs. The developer would like to distill house style from those old conversations and plans to send only the conversation IDs.

Session IDs alone are not enough for a dream, the research-preview job on the Claude API that turns a memory store plus past sessions into a reorganized store. A memory store input is needed even when transcripts are all that exist. The developer first creates an empty memory store, then passes its ID as the `memory_store` input next to the sessions. In Python:

```python
dream = client.beta.dreams.create(
    inputs=[
        {"type": "memory_store", "memory_store_id": store_id},  # the new, empty store
        {"type": "sessions", "session_ids": [session_a, session_b]},
    ],
    model="claude-opus-5-6",
)
```

One dream accepts 1 to 100 sessions.